**Q: My MCP tool only appends new entries and never overwrites or deletes. I assumed tools count as non-destructive unless flagged otherwise, so I can skip that annotation?**

The default runs the other way. In the Model Context Protocol (MCP) specification, version 2026-07-28, `destructiveHint` in `ToolAnnotations` defaults to `true`, which indicates that the tool may perform destructive updates to its environment. A value of `false` indicates that it performs only additive updates, which matches your tool, so state it explicitly in the tool definition:

```json
"annotations": {
  "readOnlyHint": false,
  "destructiveHint": false
}
```

`destructiveHint` is meaningful only when `readOnlyHint == false`, that is, when the tool isn't marked as leaving its environment unmodified. It is also only a hint: it isn't guaranteed to be faithful, and clients should never base tool use decisions on annotations from untrusted servers.